A platform lead at a logistics firm is writing an onboarding note for new engineers. He wants to list exactly which capabilities they get once the team adds Rootly support to Claude, so that people know what to ask for.

The Rootly plugin in the Claude marketplace includes seven skills, each one handling a single kind of operational task. For his note, he can name them with their jobs: alert-triage assesses alerts, deploy-check assesses proposed deploys, and incident-communications drafts updates. The incident-response skill investigates outages and active incidents, on-call looks up coverage and prepares shift handoffs, retrospective prepares post-incident reviews, and service-health assesses whether a service is down, healthy, or deteriorating. With the seven names written down, a new engineer can match a problem, such as a pending release or a noisy page, to the skill built for it.